**Design note: changing effort inside a cached Claude conversation**

*Context.* Our app holds multi-turn conversations over the Claude Messages API and relies on prompt caching. We want some turns to run at a different effort than others.

*Option A: change the top-level effort between turns.* Top-level effort affects how the prompt is rendered on the Messages API, so a switch partway through a conversation may invalidate some or all of the cached prefix. A published raw-API probe on a top-tier model illustrates the risk: the full prefix was billed again on 3 of 3 effort switches, while none of 9 continuations at unchanged effort were re-billed.

*Option B: use the per-message form of effort.* This form preserves the cache across an effort change. Its limit is compatibility, since it holds only for the models and `thinking` settings that accept it.

*An argument we set aside.* A teammate cited a report that a first-party product surface keeps its cache. Such reports don't carry over to API customers, because the serving path is different. Any claim of that kind needs an API-side probe before we count on it.

*Decision.* We adopt Option B where our model and `thinking` setting accept it. Where they don't, we treat each top-level switch as a possible cache invalidation and account for it in our cost estimates.

*Verification.* We will probe through the API ourselves, comparing cache reads on turns that change effort with turns that hold it steady. Reference figures for cost levers show only the likely shape of results, so our cost and quality numbers will come from our own eval.